"Approximately 30 percent" describes how many more tokens the same input text produces on Claude Haiku 5.5 than on Claude Haiku 4.5. It is an estimate and not a fixed conversion rate, because the real increase depends on what the text contains. Multiplying an old Claude Haiku 4.5 count by 1.3 gives a first guess only. For numbers that an application will rely on, recount the actual prompts on Claude Haiku 5.5, which uses the newer tokenizer of Claude 4.7 and later models.